Sentence chunking is the default treatment for plain text and PDF documents in the Claude API's citations feature, which links Claude's claims to supporting passages in documents you supply. The API breaks those two document types into sentences automatically. The third type, the custom content document, is handled differently: the API takes the content blocks you provide as they are and does no further chunking. That makes custom content the option for controlling citation granularity, meaning the size of the smallest citable unit, for material such as bullet points or transcripts.